The effort level in an orchestration mode (a session-level switch on the Claude API that makes the model fan work out to parallel subagents by default) is a documented effort value such as `xhigh`. No hidden level exists above the documented ones. Anthropic's Python example sets effort at the top level of each request, which requires no beta header, and keeps the value in a constant:

```python
EFFORT = "xhigh"
```